Hana is building an internal admin screen with Next and Previous buttons for browsing her university lab's Claude Workspaces. She began by designing around page numbers, then went looking for how the Claude API moves between pages.

List Workspaces (`GET /v1/organizations/workspaces`, beta organization API) uses cursor pagination: an object's ID marks a position in the list. The optional `after_id` query parameter returns the page immediately after the object with that ID, and the optional `before_id` returns the page immediately before it.

```bash
curl "https://api.anthropic.com/v1/organizations/workspaces?after_id=wrkspc_01AbCdEfGhJkLmNpQrStUvWx" \
    -H 'anthropic-version: 2026-10-21' \
    -H "Authorization: Bearer $ANTHROPIC_API_KEY"
```

Her Next button sends the current response's `last_id` as `after_id`, and Previous sends `first_id` as `before_id`. There is one exception: `before_id` isn't accepted together with the `user_profile_ids[]` filter, where only forward paging works.